A nonprofit's IT volunteer put a new fundraiser into the directory group for Premium seats, yet no Claude account was provisioned for her. The organization is on a Team plan with Just-in-time (JIT) provisioning and group mappings turned on.

The fundraiser is missing a role group. When group mappings are used in Claude or Claude Console, every user must be in a role-based Identity Provider (IdP) group to be provisioned an account. Seat-tier groups are optional and do not replace that requirement.

To map groups to roles, an Owner (Claude) or Admin (Console) opens User provisioning, toggles on Enable group mappings, clicks "Add" next to each role and selects the matching IdP group from the dropdown. Everyone who needs access should be in the appropriate groups before "Save changes" is clicked. Once the fundraiser joins the group mapped to User, she is provisioned at login.